**Identifying a revoked MCP tunnel access token**

After an access token for MCP tunnels is revoked, the Claude Compliance API activity feed at `GET /v1/compliance/activities` records which token it was. The token's id is in `token_id`. If an administrator named the token at creation, that name can appear in `token_name`, a field that may be missing or null. Revocations of these access tokens have the type `tunnel_token_revoked`.